`show_cleared_reads` is a Python helper in the Claude Cookbook context engineering notebook (March 20, 2026) that reports which file reads tool-result clearing removed. It walks the assistant messages, lists `tool_use` blocks in order as `tool_use_seq` entries of (turn, name, path), and splits those before the last clearing turn by `keep`, the count of recent tool uses whose results survive:

```python
last_clear_turn = clearing_events[-1]["turn"]
seq_before = [t for t in tool_use_seq if t[0] < last_clear_turn]
cleared_reads = [(t, p) for (t, n, p) in seq_before[:-keep] if n == "read_file"]
```

Reads in `seq_before[-keep:]` survive. Only the last clearing event counts, so after several clearings, files cleared and then re-read may be misclassified.